Planning a farmers' market vendor portal, a developer sorts three ideas: greet vendors by their Claude login, keep access to their accounts between visits, and handle a cooperative that linked the portal for billing.

Only the second involves sign-in connections, the lasting links between an app and users' Claude accounts. They matter once the portal stores users' refresh tokens, answers a vendor asking whether the app is linked, ends access for one user (after a token leak, say), or gets an error from a refresh that worked before.

The greeting needs user details only at sign-in, so the plain flow for signing in with Claude covers it. The cooperative is an organization that linked the app for billing and is managed as a linked customer. Signing in with Claude is a Beta Service: endpoints, parameters, and behavior can change, and it might not be suitable for production use.